Checking workspace trust first and running git only afterward was already the behavior of `claude ultrareview` in Claude Code. The release of October 30, 2026, numbered 2.1.314, applied the same sequence to the slash-command version, so both forms confirmed trust ahead of any git call. The slash command that received this change is `/ultrareview`.